**Looking up a single spend limit increase request by ID**

When a caller already holds the ID of a particular spend limit increase request and wants just that request, the Claude API lets it place the ID in the path of a `GET` call:

```
GET /v1/organizations/spend_limit_increase_requests/{spend_limit_increase_request_id}
```

The call retrieves that one request without approving or denying it. In the beta organization API, this endpoint is called Get Spend Limit Increase Request.